PR Steward, the agent that works on open GitHub pull requests, has two checks on any command that merges, turns on auto-merge, or force-pushes in an Anthropic-hosted environment. Both run before GitHub's branch rules apply. First, permission rules deny the usual commands for these actions. Second, auto mode's check judges commands that no rule matches. Neither is a guarantee: the rules match a command's text and the check is a model's judgment, so a command written another way can pass both.